**Decision guide: code execution or a user-defined tool in the Claude API?**

The code execution tool runs Claude's code in a sandbox that Anthropic hosts. A user-defined tool is a function your application executes when Claude requests it. Four questions separate them.

**Does the code need the network or an extra package?** The code execution container has no internet access, which also rules out installing anything beyond its pre-installed libraries. Work that calls your own service or depends on another package belongs in a user-defined tool.

**Is the job shell and file work on uploaded material?** Code execution fits. Declaring it brings `bash_code_execution` for shell commands and `text_editor_code_execution` for creating, viewing and editing files. It accepts CSV, Excel (.xlsx/.xls), JSON and XML data; JPEG, PNG, GIF and WebP images; and text files like .txt, .md, .py and .js.

**What will the sandbox cost?** Nothing when it is used with the web search or web fetch tools. Otherwise the rate is $0.05 per hour once an organization passes 1,550 free hours in a month.

**Are you ready to handle results yourself?** A user-defined tool makes your code responsible for them. Claude may request several tools in one response, and you answer all of them in one `user` message. When an execution fails, its `tool_result` sets `"is_error": true` and explains the problem. With async tools, a slow call contributes a running result to that message, and a later message carries its outcome.